**Q: Porting a short-answer classifier to Claude Fable 5.2. It ran with thinking disabled on Claude Opus 5 and a tight `max_tokens`. Anything to adjust?**

Two things need attention, because thinking is always on for Claude Fable 5.2 and `thinking: {type: "disabled"}` has to be removed.

First, reconsider that tight limit. `max_tokens` covers thinking as well as the response text, so a value sized only for a short label now has to hold both.

Second, check how you parse responses. `thinking` blocks come first in the content, so reading by position, as in `content[0].text`, can no longer be trusted to reach the answer. Pick out content blocks by their `type` instead, taking the `text` blocks for the response.